**Tasks that suit Claude Code dynamic workflows**

Dynamic workflows in Claude Code, which coordinate many subagents through a JavaScript script that Claude writes, suit tasks with a particular shape: many pieces, real judgment, and a verification step. One example is fact-checking a report against its source documents with parallel verifier and skeptic subagents. The shape also appears in document audits, content migrations, research synthesis, and triage queues. Such runs use more tokens than a single-agent session.